**Telemetry destinations leave beta (Anthropic Ruby SDK 2.22.0)**

Telemetry destinations became available outside beta in Anthropic Ruby SDK 2.22.0 on 2026-12-16. The beta resource lost its deprecated fields, stopped sending a beta value by default, and took on the same fields as the generally available API. Three fields moved one level down, and the delete response switched from `id` to `telemetry_destination_id`.

```
delivery_health.last_error      -> delivery_health.traces.last_error
delivery_health.last_error_at   -> delivery_health.traces.last_error_at
delivery_health.last_success_at -> delivery_health.traces.last_success_at
```